**Can our staff get to MCP servers through the company's identity system instead of setting up access one server at a time?**

Yes, that is the purpose of Enterprise-Managed Authorization, an official Model Context Protocol (MCP) authorization extension. It provides centralized access control by way of an enterprise identity provider (IdP), the central system an organization uses to enforce policy across its applications. With this extension, employees access MCP servers through their organization's IdP.

Enterprise-Managed Authorization is specified in the modelcontextprotocol/ext-auth repository. One condition applies: the MCP client your employees use has to support the extension explicitly. It is never active by default, and support differs between clients.